**Decision guide: which MCP working group handles my discovery question?**

Four Model Context Protocol (MCP) working groups touch on how things are found or arranged. Choose among them by asking what is being looked for.

**Is the question about the official MCP Registry?** Go to the Registry working group, which builds and maintains the official MCP Registry along with its server metadata ecosystem. Radoslav Dimitrov is the lead, and the Discord channel is `#registry-dev`.

**Is it about discovering a server through a standard document?** That is the focus of the Server Card working group, which works on discovery of MCP servers through a standardized Server Card document. David Soria Parra and Sam Morrow Drums lead it, and it uses `#server-card-wg` on Discord.

**Is it about how primitives are arranged?** The Progressive Disclosure working group explores how MCP primitives might be organized beyond flat lists. Its leads are Tapan Chugh and Sam Morrow, and its channel is `#progressive-disclosure-wg`.

**Is the thing being discovered an agent skill?** Pick the Skills Over MCP working group, whose subject is how agent skills are discovered, distributed, and consumed through MCP. Ola Hungerford, Peter Alexander, and Sambhav Kothari lead it, and its channel is `#skills-over-mcp-wg`.

| Subject | Working group | Discord |
| - | - | - |
| Official registry and server metadata | Registry | `#registry-dev` |
| Standardized document for server discovery | Server Card | `#server-card-wg` |
| Primitives beyond flat lists | Progressive Disclosure | `#progressive-disclosure-wg` |
| Agent skills through MCP | Skills Over MCP | `#skills-over-mcp-wg` |